**Q: We have separate self-hosted Claude Managed Agents deployments for different trust levels, all on single sign-on. How do I stop a token meant for one from working on another?**

Give each deployment `audiences` entries that no other deployment lists. With distinct entries, a deployment refuses the other deployments' tokens.

Role assignment needs attention as well. In each trust level's deployment, give a role only to the callers allowed at that level, and set no `default_role`. Every caller with a role can run sessions in every environment of a deployment, with whatever network and files that environment's workers reach, so holding a role there opens up that trust level.